One well-crafted skill makes a plugin more useful than five half-baked components do. That claim is the reason given for beginning a new Claude Cowork plugin with only the minimum viable set of components, the parts (skills, agents, hooks, MCP servers) that extend what Claude can do. The advice appears under the label "Start small" among the best practices of create-cowork-plugin, a skill that Anthropic publishes on GitHub inside the cowork-plugin-management plugin of the knowledge-work-plugins repository.